**Complete curl: update a deployment's schedule on Claude Platform on AWS**

*Just give me the whole command for changing a Managed Agents deployment's cron schedule on AWS.*

This calls the beta Update Deployment endpoint on Claude Platform on AWS:

```bash
curl https://aws-external-anthropic.$AWS_REGION.api.aws/v1/deployments/$DEPLOYMENT_ID \
    -H 'Content-Type: application/json' \
    -H 'anthropic-version: 2026-10-21' \
    -H 'anthropic-beta: managed-agents-2026-04-01' \
    --aws-sigv4 "aws:amz:$AWS_REGION:aws-external-anthropic" \
    --user "$AWS_ACCESS_KEY_ID:$AWS_SECRET_ACCESS_KEY" \
    -H "x-amz-security-token: $AWS_SESSION_TOKEN" \
    -H "anthropic-workspace-id: $ANTHROPIC_AWS_WORKSPACE_ID" \
    -d '{
          "schedule": {
            "expression": "0 9 * * 1-5",
            "timezone": "America/Los_Angeles",
            "type": "cron"
          }
        }'
```

The region appears twice, in the hostname and in the SigV4 signing option. Your access key ID and secret access key sign the request, while the session token and workspace ID travel as headers. The `schedule` value fully replaces the deployment's existing schedule, here with 9:00 on weekdays in Los Angeles time. Body fields that you omit are preserved.